**Q: Fable and Mythos: which ones can run code in the sandbox?**

Seven models across those two Claude families support the code execution tool. On the Fable side they are `claude-fable-5-2`, `claude-fable-5-1` and `claude-fable-5`. On the Mythos side they are `claude-mythos-5-2`, `claude-mythos-5-1`, `claude-mythos-5` and `claude-mythos-preview`.

Like every supported model, these accept all three current tool versions: `code_execution_20250825`, `code_execution_20260120` and `code_execution_20260521`.

Check the platform if you plan to use `claude-mythos-preview`. For Claude Mythos Preview, code execution is supported on the Claude API and Microsoft Foundry, which is a shorter list than the four platforms that carry the tool in general.